**How to set up AncestralFire and ask a first question**

AncestralFire is a Claude marketplace plugin for exploring family history in chat. Its listing gives a short setup sequence, which runs in this order:

1. Press **Add**.
2. Press **Connect**.
3. Open a new chat.
4. Ask about a grandparent, or type "Who's in my family?"

The plugin comes with a connector, a link between Claude and an outside service. It is named Ancestralfire, and the address it connects to is mcp.ancestral-fire.com.

No existing family tree is required before the first question. According to the listing, naming 1–2 grandparents in the chat is enough to start for free, and this needs zero external accounts. A user who keeps family records in a GEDCOM file can bring that file, and one who has a FamilySearch tree may optionally use it.

Later questions can range across the subjects named in the description of ancestralfire, the plugin's other included component. That description covers anything about the person's own family, family history or genealogy. Parents, grandparents, more distant ancestors and other relatives all fall within it, and so do questions about a family tree, whether the user wants to begin one or to grow one that already exists.